**Q: GitLab isn't on our egress allowlist, yet Code sessions in Claude Desktop on 3P still show merge request status. I assumed leaving it off the list would stop that. How do I turn it off?**

Leaving it off has no effect here. In Claude Desktop on third-party (3P), `allowedEgressHosts` doesn't limit the status reads from GitHub or GitLab. The app makes those reads with the user's own `gh` and `glab` sign-ins.

To stop the GitLab reads, set `disableNonessentialServices` to `true`. That setting stops the reads of Gerrit changes too. Gerrit is the case that the list does affect: a change on a `googlesource.com` host is read only if the list allows its review host, `<name>-review.googlesource.com`.